A procurement officer renewing a contract for a remote access product asks the security team what happens if the product is attacked before any fix exists. That case is common. VulnCheck found that nearly 29% of the vulnerabilities first known to be exploited in 2025 were under attack on or before the day their CVE was published. Anthropic's Michael Moore cited the finding in "Seven security projects for defenders to start now" (December 18, 2026) and drew two pieces of advice from it. The security team should decide ahead of time which mitigations it can apply within hours, whether that means disabling a feature, restricting access, or taking a system offline. The officer has a part too: ask the vendor how quickly it ships fixes, and write the answer into the contract.